Every week Aisha, a systems administrator, charts how many outside hosts each environment may reach. Her spreadsheet turns blanks into zeros, so one environment appears to have lost all its hosts in a single day.

The numbers come from the Claude Compliance API, in the `network` entry of an `environment_updated` activity returned by `GET /v1/compliance/activities`. That entry describes the host allowlist with four optional counts. `previous_num_allowed_hosts` is unset when the earlier networking mode carried no allowlist, and `current_num_allowed_hosts` is unset when the new mode carries none. `num_added_hosts` and `num_removed_hosts` are unset when either side of the change had no allowlist.

A blank therefore signals a mode without an allowlist rather than an empty list. Aisha should keep blanks separate from zeros and read `previous_value` and `current_value`, the networking modes, to see what changed.